# How to change the active matter in privacy-legal, and what gets loaded

With matter workspaces enabled, the privacy-legal plugin from Anthropic's claude-for-legal repository tracks an active matter (a client or engagement with its own folder). The `Active matter:` line in the practice-level CLAUDE.md, the plugin's practice profile, names it.

**To move to another matter**

1. Run the `switch` subcommand with the matter's slug:

   ```
   /privacy-legal:matter-workspace switch vendor-xyz-nda
   ```

2. The skill looks for `matters/vendor-xyz-nda/matter.md`. If the file is missing, it offers `/privacy-legal:matter-workspace new <slug>`.
3. If the file is there, the line in CLAUDE.md is edited to read `Active matter: vendor-xyz-nda`.
4. Read the matter.md summary that the skill displays, and confirm that it is the matter you meant.

**To work with no matter at all**

1. Run:

   ```
   /privacy-legal:matter-workspace none
   ```

2. The skill sets `Active matter:` to `none — practice-level context only` and confirms this with you.

**What a skill reads afterward**

A second setting in the same CLAUDE.md, `Cross-matter context:`, controls access to other matters' folders. It is `off` by default. The matter-workspace skill specifies that in that state, a skill working in one matter never reads the files of any other, and it presents this as the confidentiality guarantee that the setting is there to give.

Setting the flag to `on` permits cross-folder reading only on your explicit request, such as asking to compare your position on liability caps across the last five vendor matters. Without such a request, a skill still loads the active matter alone.